Bringing digital manga to readers worldwide in English involves complex translation work, and the dialogue has to stay natural and each character has to keep a recognizable voice. One company that automates this work with Claude is Orange, a manga startup that Anthropic's case study lists as a small entertainment business in Asia Pacific. The Anthropic product Orange uses is the Claude Platform.